# Why payroll-prep refuses plausible numbers

Anthropic's Small Business plugin, in the GitHub repository anthropics/knowledge-work-plugins, includes a skill named payroll-prep. Its "Gotchas" reference file collects mistakes that shortchange a person or double-pay a period. Such errors, the file argues, are not accounting errors, because "they land in someone's bank account on Friday." Three entries concern an invented number that looks trustworthy.

**The estimated clock-out.** The skill tells Claude never to fill in a missing clock-out with an estimate, and calls doing so "the single most damaging thing this skill could do." The resulting paycheck appears completely normal, so nobody checks it. A low guess means someone worked for free. A high guess means the owner overpaid and will never find out.

**The estimated employer tax.** An owner reads the cash total to decide whether payroll clears. A percentage-of-gross estimate, such as the line `Employer taxes (est. 8.25%)   USD 812.00`, seems precise yet can be off by hundreds, which is the margin that matters when cash is tight. When no payroll provider is connected, Claude is told to mark employer taxes as not available, show gross wages, and say that the account needs gross plus the owner's usual employer share.

**The invented burden rate.** A burden rate is a multiplier, or loading, applied to raw wages when labor is allocated to jobs. Every job margin in the business inherits it, so a guessed 22% loading makes all of them wrong in the same direction, which the file calls the hardest kind of error to notice. Claude is instructed to avoid a standard multiplier, allocate raw wages labeled as raw, ask the owner once for their burden rate, and remember the answer.